A repository that hosts a Claude plugin marketplace needs CI that checks its marketplace file and its plugins. The canonical way to get that validation is a single composite action that bundles all the checks and is meant to work without modification in any repo whose name fits the `*-plugins` pattern. That action is `validate-plugins`, published in the GitHub repository anthropics/claude-plugins-community.